**Worked example: a refactoring session on Claude Code 2.1.47**

A developer has updated Claude Code, Anthropic's agentic coding tool, to version 2.1.47 and sets out to refactor a module. Several changes in that release show up along the way.

She starts `claude` in her project directory. The tool becomes interactive sooner than before, because 2.1.47 defers SessionStart hook execution, a change that cuts time-to-interactive by about 500ms. She types `@` to mention a file, and the suggestions appear faster. The release pre-warms the file index on startup and uses session-based caching with background refresh.

Later she has background agents running while the main thread works on something else. The main thread takes a wrong turn, so she presses ESC to cancel it. In 2.1.47 the background agents continue running after that keypress. When she decides to stop all of them, she uses `ctrl+f`, which replaced double-pressing ESC for that purpose. To step through teammates she presses Shift+Down repeatedly. Navigation now uses only that key and wraps, in place of the earlier pair of Shift+Up and Shift+Down.

For the next stage she moves to VS Code and asks for a plan. The plan preview updates automatically while Claude iterates. Commenting is enabled only when the plan is ready for review, so she waits until then to add notes. She rejects the first version, and the preview stays open so that Claude can revise it.